Jamal moderates a gardening server on Discord. He'd like the assistant to mark questions with the server's own sprout emoji and to show progress on slow jobs without posting a string of new messages.

Two tools in the Discord plugin for Claude Code cover this. `react` adds an emoji reaction to any message, identified by its ID. Unicode emoji work directly, but a custom emoji like Jamal's sprout must be given in the `<:name:id>` form.

`edit_message` changes a message that the bot previously sent. It is useful for "working…" → result progress updates, where the bot posts a placeholder and later replaces it with the outcome. The two tools differ in reach: `react` works on anyone's message, while `edit_message` works only on the bot's own messages, so it can't alter what members wrote.